The Claude web fetch tool consumes tokens according to the size of what it retrieves. Typical figures are about 2,500 tokens for an average 10 kB webpage, about 25,000 tokens for a large 100 kB documentation page, and about 125,000 tokens for a 500 kB research paper PDF. On the Claude API those tokens are billed at standard rates when the content becomes part of the conversation context.